Feeding an organization's Claude activity events into downstream tooling requires a programmatic way to read them. Auditing that activity, and retrieving or deleting content, are related jobs that fall to security, legal, and compliance teams. Anthropic supports all three through the Compliance API, which opens the organization's Activity Feed to both Claude Enterprise customers and Claude Console customers. Access varies with the type and scopes of the credential used, and content such as chats and files is served for Claude Enterprise data only.